**Q: I figured I could generate the Sign in with Claude client secret now and look it up in the Console whenever I deploy. Is that fine?**

That plan won't work, because the Claude Console shows the secret a single time. Copy it when it appears.

To make one, open the app's **Client authentication** tab, click **Create client secret**, and follow the prompts. This applies to confidential clients, the type for apps with a back end, in the beta for signing in with Claude.

Once you have the value, store it on your back end, the server that you run, and leave it out of your source code. The client ID is public, but the client secret is the credential that authenticates your app.